Someone who wants to create, manage and report on TikTok Ads in Claude can find a plugin for those three jobs in the Claude marketplace. The plugin is named TikTok Ads by Markifact, and its listing sits at claude.com/marketplace/plugins/tiktok-ads-by-markifact. Markifact describes it with the line "Create, manage and report on TikTok Ads in Claude."